A choir director's nephew maintains the group's sheet-music catalog on a Windows laptop. He wants to log in to Claude Platform through the browser from a terminal, then launch his cataloging script from PowerShell as usual.

The first half works through Windows Subsystem for Linux (WSL). On Windows, the `ant` CLI can be installed inside WSL with the same curl command that macOS and Linux use, and the sign-in can follow there:

```bash
curl -fsSL https://platform.claude.com/install/ant.sh | sh
ant auth login
```

The second half of his plan has to change. A developer who signs in with the CLI inside WSL should run their code inside WSL too, so that the code finds the sign-in. He launches the cataloging script from the WSL shell rather than PowerShell, and the Claude SDK uses the credentials automatically unless `ANTHROPIC_API_KEY` is set.